**Q: Building a research tool on Claude Sonnet 5.6. I want web search, source citations and a strict JSON reply in one call. Possible?**

You can have two of the three. Citations are incompatible with Claude API structured outputs (`output_config.format`), and a request that combines them returns a 400 error. Web search is a different matter: on Claude Sonnet 5.6 and Claude Opus 5.6 it works alongside structured outputs, but the JSON that comes back carries no citations.

So decide whether the request needs citations or the schema. If you keep the schema with web search, call `messages.create()` instead of the Python or TypeScript `messages.parse()`. That helper reads the first `text` block, and the JSON should be read from the last one once `stop_reason` is `end_turn`.